**Making one tool run on every request**

Some tasks need the same tool called each time. A function that rates the sentiment of tweets, for example, should produce scores whatever the tweet says. On Claude Haiku 5.5, the Claude API can guarantee this by naming the required tool in the request. The same forced request returns a 400 on Claude Fable 5.1, Claude Sonnet 5.5 and Claude Opus 5.5, so the chosen model matters. The parameter responsible is `tool_choice`, written in the Anthropic Python SDK as `tool_choice={"type": "tool", "name": "print_sentiment_scores"}` for a tool called `print_sentiment_scores`.